# Worked example: from Q2 survey comments to a reusable skill in Claude Cowork

An HR lead has the open-text responses from the Q2 engagement survey and follows Claude Academy's "Engagement survey to action plan" use case, a 10-minute HR workflow in Claude Cowork. The goal is a one-page People brief with top themes, supporting quotes, and a 30-day action plan.

With Claude pointed at the working folder `People / engagement-Q2`, she makes two adjustments that improve the draft. She drops a brief that she likes into the folder so that Claude matches its structure and voice. She also appends one line to the recommended prompt, asking Claude to mark uncertain points so that she knows where to look first in review:

```
Theme the open-text survey responses, segment by team and tenure where the data allows, and separate loud-minority comments from broad signal. Output a one-page People brief: the top three themes, two or three supporting quotes per theme, and a draft 30-day action plan for each. Never attribute a quote to an individual.

flag anything you're not confident about
```

When the draft arrives, she reads the flagged passages first and gives feedback. She then wants to keep that work. A plugin skill, such as `/org-planning` from the Human Resources plugin, is a starting point: it can be customized with her own practices, or she can save what she has done as a skill of her own. One prompt offers both routes:

```
Make what we've done in this task so far into a skill, or edit the /org-planning skill with my feedback.
```

After a few minutes of conversation, the skill runs with her standards from then on.